**Pod address as sandbox identity at `cma-egress`**

`cma-egress`, the egress gateway of self-hosted Claude Managed Agents, is the proxy that carries sandbox traffic to the internet. On Kubernetes it distinguishes one sandbox from another by the address of its pod, which means each address has to arrive at the gateway unchanged. Some cluster networks rewrite pod addresses; kube-proxy does so with the `--masquerade-all` option. When every request gets a `503` error, such rewriting is the probable reason.